Every month Hassan, an accountant, retypes figures into an old desktop bookkeeping program, field by field. He'd like Claude to do the clicking and typing for him.

Computer use in Claude Cowork fits this job: Claude clicks, types and navigates his screen directly. Because it reaches his actual computer, the Claude Desktop app must be open on that machine even when the session runs in the cloud. Starting the task from web or mobile also goes through the desktop app.

Plan conditions matter. Computer use is available on Pro, Max and Ultra plans. On Team and Enterprise plans it is in beta and rolling out to organizations gradually; there it doesn't work in tasks started with the "Cowork" option, and it works in the new Claude experience, which combines chat and Cowork, once an owner turns it on.